# Timeline: what was run and changed in the single agent loop kit

The README of the single agent loop kit (anthropics/single-agent-loop-kit) separates what has run on a real model from what has not. Both real runs used the kit's support-desk example and were done by one person on one model.

**First run.** It covered the audit, a twelve-task baseline and the returns fold. A fold turns a subagent into a skill and tools in the main agent.

**Second run.** It covered a seventeen-task baseline and the `diagnostics` subagent called as a tool. Both runs are recorded as they came out in `examples/support-desk/example-run/`, and each write-up states what was removed from it after the run and what its run did not show.

**After the second run.** The skill's wording changed, and the README says no session has followed the reworded steps yet.

**After both runs, checked offline only.**
- Reference loop: a tool that writes requires a write gate, subagent tokens count against the budget, tool call batches are capped, and an answer the verifier rejects twice is withheld.
- Skill loaders: they refuse two skills with one name, and a skill that links out of the folder.
- Scripts: names from input are escaped before printing, and `compare.py` stops on a grade that is not a number.
- Example: each task names the signed-in customer, the runner checks task ids, a subagent's write needs a write gate, the router refuses a call it did not declare, and `single_loop/` checks who owns a record.

**Not run on a real model.** The list covers the merge and upkeep steps, the finished `single_loop/` version, tasks t18 and t19, starting from a repo with no eval, and any system other than the example.